After distributing a plugin in Claude Enterprise, an admin may want to know which people really invoked it, something the dashboard's org-wide totals cannot reveal. The Analytics API can narrow results to that plugin by name and split them into a row for each user; skills and connectors work the same way on their own endpoints. Grouping by product surface or by RBAC (role-based access control) group is also possible. The per-user breakdown comes from adding this parameter to the request:

```
group_by[]=user_id
```